**Reverting a change and reading the result**

Two needs come up after a hill-climbing round edits a Claude-powered app: backing the edit out cleanly, and seeing the complete edited file as it stood in that round. A diff serves the first need. The second takes a full copy, since otherwise earlier patches must be replayed. Each round's `vN/` directory accordingly holds `change.patch` plus a snapshot of the system prompt, skill file or other artifact, for example `vN/skill.md`.